A web analytics engineer at a publishing group is preparing measurement for a newly launched site. He has many pieces to set up in Eulerian, from the site itself to the goals and the steps visitors pass through, and he would rather describe the work in conversation.

The Eulerian Marketing Platform MCP offers this through its Collect & Tracking Configuration features. Once it connects Claude to his Eulerian Technologies account, Claude can manage what the Claude marketplace listing calls "the full tracking setup". That covers campaigns, publishers, products, goals, funnels, profiles, sections, labels and custom parameters. It also covers SEM accounts, SEM campaigns and SEM creatives, along with websites and tracking hostnames. For the new site, he can ask Claude in plain English to work on the website, tracking hostname, goals and funnels.